Mei, the sole technical person at a small nonprofit, needs to move a former volunteer developer back to an ordinary member role. It is a one-time change, so she would like a single terminal command instead of a program.

A curl call to the Claude API's Update User endpoint, `POST /v1/organizations/users/{user_id}`, does it. She sets `USER_ID` to the member's User ID and `ANTHROPIC_API_KEY` to her key, then runs:

```bash
curl https://api.anthropic.com/v1/organizations/users/$USER_ID \
    -H 'Content-Type: application/json' \
    -H 'anthropic-version: 2026-10-21' \
    -H "Authorization: Bearer $ANTHROPIC_API_KEY" \
    -d '{"role": "user"}'
```

The `Content-Type` header marks the body as JSON, the optional `anthropic-version` header carries `2026-10-21`, and the `Authorization` header sends the key after the word `Bearer`. The body sets `role` to `user`, a value that Console and API organizations accept and that Claude Enterprise organizations accept too. A successful call returns an `OrganizationUser` object.